Getting an inbox sorted, learning which messages need your attention and receiving draft replies that sound like you are three results of one skill in Claude's Small Business plugin, named `inbox-manager`. It works with Slack, Notion, Microsoft 365, Google Calendar and Gmail. You can start it by describing the job in plain English or by typing `/` in the chat bar and choosing it from the list.